A user profile ID identifies one end customer on requests that a platform sends to Claude. On Amazon Bedrock and on Claude Models on Google Cloud (Google managed), the ID alone doesn't activate the Anthropic programs that apply to that profile. The AWS account or Google Cloud project sending the request has to be linked as well. Anthropic can't tie IDs from an unlinked account or project to the platform's user profiles, so the programs don't take effect on those requests.